Two verdict timeouts exist in Inference hooks, which are offered only to Claude Enterprise organizations, and an administrator sets both. Each limits how long Anthropic waits on the AI security server that returns allow or deny verdicts.

| Setting | Range | Default |
| --- | --- | --- |
| Verdict timeout | 1 to 10,000ms | 5,000ms |
| **File verdict timeout (ms)** | 1 to 10,000ms | 10,000ms |

Tool call frames have no separate setting and use the verdict timeout. File frames use the second row.